**Q: Can a platform ever skip the Platform Zero Data Retention terms and still serve Claude Opus 5.6 under Legacy ZDR?**

In two situations. A platform that offers Claude to its own customers normally needs two things to use Claude Opus 5.6 under Legacy ZDR (legacy zero data retention): its account team's confirmation that it's eligible, and acceptance of the Platform Zero Data Retention terms.

The terms drop out if terms you signed earlier already cover the model. They also aren't needed for non-promptable offerings when your account team confirms that those are the only offerings you have. Neither exception removes the eligibility confirmation, so ask your account team in every case. These rules don't apply to Enterprise Frontier Safeguards requests or App Attest apps.